Revoking staging's access to the Claude API while production keeps running requires that the two be configured independently. For Google Cloud workloads that use Workload Identity Federation, exchanging Google-signed identity tokens for short-lived Claude API access tokens, the unit to split is the rule that matches those tokens. Giving production, staging and any other environment its own Anthropic federation rule means that revoking one leaves the rest untouched.